An estimate of how much a change will save on the Claude API depends on current figures, and rates recalled from memory are not an acceptable input. For the price of any model, the place to look is Anthropic's live Pricing page. Before putting a size on any saving, a `/claude-api cost-optimize` pass fetches that page along with Anthropic's platform guide titled "Optimizing for cost and intelligence".